**Fable 5.1 vs 5.2 on defect search: any effort level where the older one wins?**

None on Anthropic's internal defect-search benchmark. With each model running alone, without subagents, Claude Fable 5.2 scored above Claude Fable 5.1 and cost less at all three effort settings compared:

| Effort | Score gain for Claude Fable 5.2 | Cost versus Claude Fable 5.1 |
| --- | --- | --- |
| `low` | 3.6 points | 32% less |
| `medium` | 3.8 points | 37% less |
| `high` | 6.1 points | 21% less |

The biggest saving appeared at `medium` and the biggest score gain at `high`. This is one benchmark at the list prices of the time, so test the upgrade on your own workload before switching.